**Scope of a route: host and port, all paths**

A route on a Claude Enterprise MCP tunnel maps a name to an internal host and port, and it exposes each path served there. Claude can reach those paths, and so can any process that can reach the tunnel's proxy. For that reason the allowed targets are narrow: MCP servers that require OAuth and, if sign-in needs it, the authorization server that they use. Route to nothing else.